**How much detail a Claude Code prompt needs**

Listing every file to open and every command to execute is unnecessary in Claude Code, since Claude determines those itself. What helps is context and direction. A bug report could state the symptom (checkout is broken for users whose cards have expired), point to the area (`src/payments/`), and name the goal (investigate and fix it). Prompting this way resembles handing a task to a capable colleague, which is to say delegating rather than dictating.